**My Claude API cost review found nine possible optimizations and I'm recommending only two. Will that look lazy?**

Two out of nine is a normal outcome, because most levers don't earn a place on any given workload. A lever falls below the cutoff when its savings ceiling (the most it could save) is a small fraction of the bill, or when it wouldn't repay the paid runs and effort needed to validate it. Such a lever doesn't justify an eval cycle. Show where your list stops so readers can see that the other seven were sized and excluded. On a small bill the honest shortlist can even be empty, and "nothing here is worth changing" is a successful finding that you report plainly.